Numbering each user's rows from newest to oldest is written `ROW_NUMBER() OVER (PARTITION BY user_id ORDER BY created_at DESC)`. Ranking items by revenue inside each category is written `RANK() OVER (PARTITION BY category ORDER BY revenue DESC)`. A third option, `DENSE_RANK() OVER (ORDER BY score DESC)`, ranks by score across all rows. All three rely on an `OVER` clause to define the rows and order being ranked. They are the ranking window functions in `sql-queries`, a skill in the data plugin of Anthropic's knowledge-work-plugins GitHub repository.